**Q: Our last gap review came back with "update the policy" on every line, which helped nobody. Would claude-for-legal's policy-diff skill hand me the same vague advice?**

A: Its instructions rule that out. In the regulatory-legal plugin, `policy-diff` compares a regulatory change against your indexed policies, and each comparison block has a "Change needed" field that must be specific. The skill contrasts the two styles directly: Claude should write something like "add a paragraph on X", and it should not write "update the policy". The field describes the change and stops there, since the skill identifies what needs updating and leaves the drafting of the new policy language to policy-drafting or to a human.